A tech lead is willing to let an AI run tests freely, but he wants to be asked before it does anything more consequential in the team's repository. His question is who decides which actions need a human's yes. With Claude Code, the user decides. Claude Code is designed to work within limits the user sets, and three mechanisms determine what runs with or without approval: permission modes, allow and deny rules, and hooks. Allow rules name what is permitted and deny rules name what is refused. The tech lead would choose a permission mode and set these rules and hooks so that they reflect which actions may proceed on their own and which must wait for his approval.